**I already chat with Claude daily. What does "working agentically" add beyond that?**

As AI Fluency for Scientists (beta) on Claude Academy explains it, a chat requires you to steer each step, so the time savings stop when you step away. Working agentically means passing an entire workflow to the AI and also knowing how to judge whether its result can be trusted. The course section "Learn to work agentically" teaches both halves. You finish it with two concrete outputs: a tested skill that handles part of your work the way you would do it, and an agent that reports on your field each week.